A support supervisor at an online store wants refunds and cancellations handled without a person clicking through each step. He cannot write code, and he needs to see why any refund was granted or refused.

Kodif's customer support platform uses Claude in Amazon Bedrock to power autonomous customer service agents, which are AI agents that carry out complex workflows like refunds and cancellations. According to Anthropic's Kodif case study, support teams build these automations with natural language instructions. The automations interact with multiple tools, such as Shopify, while keeping a consistent brand voice.

Each automation also includes detailed reasoning for its decisions. That makes the AI's actions transparent and debuggable. The supervisor would describe the refund workflow in ordinary sentences, and when a result looked wrong he could read the reasoning behind it.